`REVIEW.md` reaches several stages of Code Review, the Claude Code feature that reviews pull requests. The agents that find issues and the agents that verify them are both given its contents as the repository's review instructions, together with Code Review's default review guidance. The step that writes the final review then consults the file before it settles severity and writes the summary.